**Workload Identity Federation tokens once `setup` has finished**

Workload Identity Federation tokens are short-lived credentials involved when the setup component authenticates during a programmatic Docker Compose install of MCP tunnels on Claude Platform (research preview). Their default lifetime is 1 hour, and they expire automatically. After setup completes, you have nothing to revoke. The next actions are writing the proxy config and starting the deployment.